"But I already added it," says Ingrid, who runs IT for a research lab. She put the analysis repository into a Claude Tag bundle last week, and Claude uses it happily in the genomics channel. In the imaging channel, Claude says it can't get to the code.

A bundle is a set of access whose places decide which channels can use it. A GitHub repository granted in a bundle that doesn't apply to a channel isn't reachable in that channel.

Ingrid confirms this in **Organization settings > Claude Tag**: she opens the imaging channel's page from the **Channels** tab under **Claude's access** and finds the repository missing from its **Claude's access** table. To fix it, she opens the bundle, and under **Where it applies** clicks **Add place**, chooses the channel under **Where**, clicks **Add**, and clicks **Save changes**.